The `compaction` block returned by on-demand compaction (a Claude API beta) is a signed summary that stands in for the messages it covers. The application removes those messages, places the block first in `messages`, and adds the next turn after it. For example, if user 1, assistant 1, user 2 and assistant 2 were summarized, the next request contains the block followed by user 3. Claude receives the summary at the position those four messages used to occupy.